**`claudeCode.attachSelection`**

The `claudeCode.attachSelection` setting of the Claude Code VS Code extension adds the text you select in the editor to your messages and displays that selection in the prompt box. Its default is `true`, and its minimum extension version is v2.1.300. Switching it off stops the automatic attachment, but you can still include a selection deliberately by adding it as an @-mention.